What a social studies lesson covers, and the standard it quotes word for word, belong to the state standard in Anthropic's `k12-lesson-plan-creation` skill. Even if no state standard is available, the skill forbids Claude to put a C3 dimension or indicator in its place. The reason is that the skill's social studies reference assigns the C3 Framework a different job, inquiry design, which shapes sourcing, argumentation, civic action and the inquiry arc but does not set standards.